**Coming from hand-rolled HTTP calls, I expect to build JSON and parse JSON. What does the request/response cycle look like in Anthropic's C# SDK?**

You work with typed objects at both ends. Each call to the Claude API starts with an instance of a `Params` class, which you hand to the client method it belongs to. The SDK then deserializes the reply into an instance of a C# class. With messages, the input type is `MessageCreateParams`, the method is `client.Messages.Create`, and the return type is `Task<Message>`, so you await it:

```csharp
using Anthropic;
using Anthropic.Models.Messages;

AnthropicClient client = new();

MessageCreateParams parameters = new()
{
    MaxTokens = 1024,
    Messages = [new UserMessageParam { Content = "Name three sorting algorithms" }],
    Model = Model.ClaudeOpus5_6,
};

Message message = await client.Messages.Create(parameters);
```

After the `await`, `message` is a typed `Message` whose `Content` you can loop over.